A university lab administrator has researchers running Claude Code on a dozen shared workstations. The telemetry shows sessions, but not which computer each came from, so he keeps a sign-in sheet.

Claude Code can report the machine itself. On v2.1.326 or later, `OTEL_RESOURCE_INCLUDE_HOST=1` adds the machine's name and ID to the OpenTelemetry export. He can set it under `env` in managed settings or user settings:

```json
{
  "env": {
    "OTEL_RESOURCE_INCLUDE_HOST": "1"
  }
}
```

Exporting it in the shell from which `claude` is started also works. Project or local settings are the wrong place: if the variable is set only there, the attributes don't appear. Running `/status` in a terminal session shows which variables Claude Code ignored, which helps him spot that mistake.